Seven platform listings and nine model IDs define where one Claude feature has stable status. The platforms are Microsoft Foundry, both the Google managed and Anthropic managed forms of Claude Models on Google Cloud, Claude Platform on AWS, Amazon Bedrock, Amazon Bedrock (bedrock-runtime) and the Claude API. The models are `claude-fable-5-2`, `claude-mythos-5-2`, `claude-fable-5-1`, `claude-mythos-5-1`, `claude-opus-5-6`, `claude-opus-5-5`, `claude-sonnet-5-6`, `claude-sonnet-5-5` and `claude-haiku-5-5`. The feature, which decides whether resent thinking blocks from earlier turns are usable, is preserved thinking.